An operations lead at a port-scheduling company assumed that anything an agent writes and runs would execute out on the workers, away from the machine that hosts the agent server. A teammate asked her to confirm that before go-live.

For one feature the assumption is wrong. On a self-hosted Claude Managed Agents server, dynamic workflows run agents' scripts inside the server itself. Dynamic workflows are a beta feature, and they are on by default, so a fresh installation already has them enabled without anyone opting in.

That default differs from features such as MCP servers, Git repositories and web tools, which stay off after installation until you set them up. For dynamic workflows, the operator has to decide whether to keep the feature on, knowing where the scripts run.